An engineer at a recipe-planning app would like to bundle two changes into one maintenance window: upgrade self-hosted Claude Managed Agents from 0.18.0 to 0.20.0, and move the agents' instruction packages into object storage. Doing both at once removes a way back.

The setting in question is `skills.store`, which keeps skills in a bucket. After the servers have run with it, releases 0.18.0 and earlier don't start on that database. A problem discovered the next morning couldn't be handled by starting the old release on the same data.

The safer order is to upgrade first, without `skills.store`, and run 0.20.0 until the team is sure it will keep the release. The move to a bucket comes afterward as a separate change.